**Q: New to this. I installed Claude Code on a remote machine that I reach over SSH, and the browser sign-in can't get back to the terminal. How do I finish logging in?**

Paste the code into the terminal. The browser callback, the step that hands the sign-in result back to Claude Code, needs to reach localhost, and over SSH it may be unable to. Claude Code 2.1.126 (May 1, 2026) changed the login command to accept the OAuth code pasted into the terminal when that callback can't reach localhost:

```bash
claude auth login
```

The release named three environments where this applies: WSL2, SSH sessions and containers. Check with `claude --version` that the remote machine runs 2.1.126 or later.